Binder Gauntlet's screen accepts one chain per binder, so its PD-L1 back-test turned each antibody variable region (Fv) into a single chain in two ways: heavy variable domain, a (Gly₄Ser)₃ linker, then light variable domain; and the reverse order. The constructs were made for the back-tests page. None is a marketed format, no linker is resolved in any of the deposited structures, and the two orientations of one antibody are not independent observations.